**Bring-your-own certs, Claude Enterprise MCP tunnel. Still need both tokens?**

Only one of them. A tunnel stack that uses your own certificates needs a connect token. It doesn't need a setup token, and it doesn't need access to `api.anthropic.com`.

The reason is who adds the certificate authority (CA). You create the CA, and an Owner or Primary Owner adds it in claude.ai, so that step isn't left to the stack's setup component as it is under the setup token option. This holds for both ways of using your own certificates: supplying just your own CA, or supplying the server certificate for the stack's proxy as well.